An equity analyst moves among four office apps every day: a spreadsheet for his model, slides for the meeting, a document for the memo and email for the morning note. Pasting text into a separate chat window and back breaks his concentration.

Claude for Microsoft 365, from Anthropic, removes that detour by running inside Excel, PowerPoint, Word, and Outlook. There it can read formulas, build and update models, edit slides, write memos, and send briefs without the user needing to leave those apps.

Anthropic describes a sequence that mirrors his day. A user builds and refines a model in Excel, turns it into a deck in PowerPoint, writes up the memo in Word, and sends a morning brief in Outlook. Claude for Microsoft 365 is also one of the ready-made apps for deploying Claude for Financial Services.